**Q: I typed in our bootstrap URL locally, and Claude Desktop shows a prompt with Allow and Quit. Can I accept just some of the settings, or dismiss it for good with Quit?**

Neither is possible. Claude Desktop v1.32352.0 (2026-08-17) changed this for third-party (3P) deployments whose bootstrap URL, the address the app fetches its configuration from, is locally configured rather than device-managed. Settings from that URL that need user approval became all or nothing. Nothing took effect until the user chose Allow. Choosing Quit closed the app, and the question came back at the next launch. The change was specific to locally configured URLs, not ones set through device management.